# Lab exercise: from an empty Claude Console to a configured shell

**Goal.** Create a personal Developer API key, a secret that lets your code call Claude through the Claude API, and make it available to the SDK and the CLI.

**Part 1: reach the dialog.** Sign in to the Claude Console, creating an account if you have none. Open `platform.claude.com/keys/api-keys` and click **Create key**. Should a list of other ways to connect come up first, click **Somewhere else**.

**Part 2: fill it in.** Give the key a name such as `lab-practice`, then make three choices:

- For **Expires**, decide how long the key should last.
- For **Linked account**, select your own name, the entry marked **(you)**.
- For **Scope**, select the workspace the key will work in.

**Part 3: set the variable.** Copy the key, which is shown in full only once, store it safely, and run this in bash with your value:

```bash
export ANTHROPIC_API_KEY="sk-ant-..."
```

**Check your understanding.**

1. *Who does this key act as?* You. Linking a key to your own name makes it a personal key.
2. *Can you extend the key's lifetime next month?* No. **Expires** can't be changed once the key exists.
3. *What must you configure so that the CLI finds the key?* Only the environment variable. The CLI, like the SDK, reads `ANTHROPIC_API_KEY` automatically.
4. *Will tomorrow's new terminal have the key?* Not from this command, which covers the current shell session only. Setting the variable for all new shells, or on Windows, is done separately.